A family-tree research site would be in trouble if someone who came back through Claude got a second, empty account with none of their ancestors in it. The developer wants to check both the first visit and the return.

The connector's test page on claude.ai covers both for sign-up from your connector, part of the Signing in with Claude beta. For the first visit, he clicks **Connect**, clicks **Continue with Claude** in Claude's dialog box, and completes the connection. The pages along the way should be the same ones he saw on his test server.

For the return, he logs out of the site and goes back to the test page. He clicks **Test again**, then **Continue with Claude**, and completes the connection once more. The correct result is the same account as before.